The `message` field of the `error` object is what distinguishes the 503s from the Compliance API local session endpoints, which serve sessions run on users' machines. Four conditions all report `overloaded_error` as their type: the local-sessions index is unavailable, captured content is unavailable, retention overrides cannot be evaluated, or session tags cannot be read. Each has its own fix, so a handler has to inspect the text. This is one of the few exceptions in the Compliance API, where matching on HTTP status and `error.type` is the normal rule.